In Rust, a developer is writing a small service that lets Claude Opus 4.6 operate the desktop software of a CNC woodworking shop. He has started patching a raw header onto each HTTP request by hand because the model needs a beta feature.

The SDK has a place for this. Claude Opus 4.6 supports computer use only through `computer_20251124`, one of two earlier beta versions of the tool; the other is `computer_20250124`. Calls with either version go through the SDK's beta namespace, and the header value, here `computer-use-2025-11-24`, is passed through the SDK. In Rust the method is `.add_beta()`.

Other languages spell it differently: `.addBeta()` in Java, `Betas` in C# and Go, and `betas` as the general name. The parameters of both earlier versions are documented in the beta Messages API reference.